# Worked example: three scheduled routines for claude-tag-oncall

A team using the claude-tag-oncall plugin for @Claude in Slack wants its recurring oncall chores to run on a schedule. The plugin's README notes that routine prompts can be short, since the skills fill in the detail, and it supplies three examples.

**The handoff.** Following the README's advice, the team first tries the handoff manually at the end of a rotation by asking @Claude to "run the oncall handoff". The person going off call corrects the report, and the person coming on asks questions in the thread. The README describes this first run as low risk and as a quick way to see whether Claude is reading the right sources. The team then schedules it for every rotation change, filling in the placeholders:

```
Every <rotation change, e.g. Monday 09:00 <timezone>>, run the oncall
handoff for this channel's rotation and post the report in a new thread.
```

A request as brief as "run the handoff every Monday 09:00" is the README's other example of scheduling it.

**The morning sweep.** To catch unanswered alerts, the team adds:

```
Each weekday morning, list alerts in this channel from the last 24 hours that nobody replied to,
with a one-line triage each.
```

**The self-review.** The oncall memory is the shared set of notes about each team's oncall that every channel reuses. The README recommends a periodic self-review so that corrections feed back into that memory through a person:

```
Every two weeks, review how alert handling went in this channel and suggest changes to the oncall
memory for a person to apply.
```

This last prompt asks only for suggested changes, and a person applies them.